**What does the asterisk do in `system:serviceaccount:inference:*`? I found it in one of our Anthropic federation rules for EKS.**

A trailing `*` turns the `subject_prefix` of a Workload Identity Federation rule into a prefix match. The value you found therefore covers every Kubernetes service account in the `inference` namespace, and all of them map to the same Anthropic service account when they authenticate to the Claude API.

Keep it only if that shared mapping is what you intend for the whole namespace. Otherwise, pin both the namespace and the service account with the exact `system:serviceaccount:<namespace>:<name>` value and no `*`:

```json
"subject_prefix": "system:serviceaccount:inference:inference-worker"
```